The Data retention page in the Claude Console is where Enterprise Frontier Safeguards (EFS), in beta, is turned on for a Claude Platform on AWS workspace. At the top of the page, switch from **Organization** to the workspace created for EFS. Select the **Enterprise Frontier Safeguards** card, then your storage, and then your own encryption key if you want one. Stay on the page throughout and save a single time, after every selection is made.